# Worked example: fixing a validation crash with Claude Code

A developer learns that accounts without an email address crash the validation step of their service. They open Claude Code in the repository, and their first draft of the prompt is a list of instructions:

```text
Open userService.ts, find the validate function, add a null check on line 42.
```

This draft dictates the steps and never says what is wrong or why it matters. Claude Code can explore the codebase itself, so the stronger prompt describes the result and lets Claude work out where the change belongs:

```text
Users with no email are crashing the validation step.
Make it handle that gracefully and add a test.
```

Three additions improve the request further.

**The error, word for word.** The developer copies the full stack trace into the prompt and does not paraphrase it. The exact filename, line number and message are the details that lead Claude to the right place quickly, and a summary such as "it throws somewhere in validation" drops them.

**A known file.** If the developer is already sure which file is involved, they reference it by typing `@` and then the path, in the form `@path/to/file`. For a bug in the login code, that would be `@src/auth/login.ts`.

**A finish line.** The prompt closes with acceptance criteria, meaning the conditions under which the work counts as done. Giving them at the start is more efficient than going through several rounds of revision.

The assembled prompt looks like this, with the real trace and path filled in:

```text
Users with no email are crashing the validation step. Make it handle that
gracefully and add a test. The relevant file is @path/to/file.

<full stack trace pasted here, unedited>

Done means: tests pass, no new dependencies.
```